**Each Monday our finance lead wants a list of who's waiting on a bigger Claude Enterprise allowance, with how much they've used. What's the simplest way to fetch that?**

Call the Spend Limits API's `GET /v1/organizations/spend_limit_increase_requests` with `status[]` set to `pending`, which returns only requests awaiting an admin. In the Python SDK:

```python
import anthropic

client = anthropic.Anthropic()

waiting = client.beta.organization.spend_limits.increase_requests.list(
    status=["pending"], limit=50
)
for increase_request in waiting:
    print(increase_request.id, increase_request.spend_summary)
```

A pending request normally includes a live `spend_summary`, showing the requester's current effective spend limit and their spend so far this period, so no second lookup is usually needed. Plan for gaps, though: the field might be `null` (`None` in Python) when it couldn't be computed. The Enterprise Admin API key needs `read:spend_limits`.